# Design note: storing enumerated fields from Compliance API activities

**Context.** We load entries from `GET /v1/compliance/activities`, the Compliance API's activity feed, into a database. Three fields take a listed set of string values, and we need column types for them.

**`account_type`.** It appears on `verification_portal_account_linked` and `verification_portal_account_unlinked`, with the values `"aws_account"`, `"google_cloud_project"`, `"unspecified"` and `"user_profile"`. More may be added over time. We store it as required text with no database enum, so a new kind of account does not break loading.

The companion `account_id` is text as well. On `verification_portal_account_unlinked`, which is written when an account formerly linked in the Verification Portal is unlinked from the organization, the value can be an AWS account ID, a Google Cloud project number or a user profile ID such as "uprof_01HX...". A numeric column could not hold the last form.

**`role`.** It appears on `verification_program_role_invite_sent`, the record of an email invitation to hold a role in the organization's verification program. The current values are `"accountable_officer"` and `"unspecified"`, and this list may grow too. We store it as required text next to `program_slug`.

**`request_source`.** It appears on `workspace_spend_limit_created` and `workspace_spend_limit_deleted`, which record the creation and deletion of workspace-level API spend limits. Its values are `"admin_api"`, `"console"` and `"unspecified"`. Unlike the other two fields, it is optional and may be null, so its column is nullable.

**Decision.** All three fields can hold the literal string `"unspecified"`. We keep that string as received. For `request_source` we do not convert it to NULL, which we reserve for a null or missing field.